**Ledger gates and what lies behind them: MYOB and Xero**

The smb-router skill in Anthropic's Small Business plugin (repository anthropics/knowledge-work-plugins) relies on `connector-map.md` for each skill's required connectors, optional connectors and zero-connector fallback. Its purpose is to keep the router from recommending something that will partially fail and to let it offer the fallback path instead. Five finance skills involve a ledger, a category that includes MYOB and Xero.

| Skill | Connected path requires | Fallback with no connector |
|---|---|---|
| `cash-flow-snapshot` | A ledger or a payments connector | CSV upload |
| `month-end-prep` | A ledger | Statement/CSV uploads |
| `invoice-chase` | A ledger | AR CSV in, drafted reminders out |
| `ap-processor` | A ledger plus Mail (Gmail or Microsoft 365) | PDF/photo bill upload, entries exported |
| `tax-season-organizer` | A ledger | CSV/document upload |

The tax math in `tax-season-organizer` is US-only.

MYOB and Xero open the same gates but hold different data. According to the map, MYOB offers profit and loss (P&L), accounts receivable (AR) and accounts payable (AP) balances, sales totals and payment terms. Bank and cash balances, vendor or payee detail and customer email addresses are missing from it. When a skill needs one of those items, it asks the owner or turns to another source and tells the owner that it did.

Xero's entry lists P&L, bank transactions, bills, invoices, aged receivables and the organisation record. Attachments on bills and invoices are visible through it.